One hundred eighty thousand pages of old council minutes sit in a town archive, each needing a one-line Claude summary. The archivist's Java plan is to send everything in a single submission in January and fetch the output in March.

Both halves of that plan run into Message Batches API limits. A single batch holds up to 100,000 requests or 256 MB, so 180,000 requests need at least two batches, and more if long pages push a batch past the size cap.

March is also too late. Results stay available for 29 days, and the clock starts when the batch is created, not when it finishes. Since processing takes at most 24 hours, the Java job can call `client.messages().batches().resultsStreaming(batch.id())` once each batch has ended and save the summaries in the archive's own database.